Two tickets land on Babak's desk at a tutoring company: make the homework-hint service call Claude, and build a weekly report of the organization's Claude usage. He hopes one credential will handle both.

Each Claude API request carries a credential that tells the API who is calling, such as a person or a service account. For calling Claude from accounts and organizations in the Claude Console (`platform.claude.com`), the options are CLI sign-in, Workload Identity Federation, App Attest and a Developer API key. The hint service uses whichever one matches where it runs.

The usage report is a different kind of work. Managing an organization, such as reading usage or inviting members, uses Admin API keys and tokens. An Admin API key can't call Claude, so it won't serve the hint service.